**Rate limit of Delete Plugin**

Delete Plugin, the Claude API endpoint `DELETE /v1/organizations/plugins/{plugin_id}` that permanently removes a Plugin, is limited to 60 requests per minute per organization. The allowance is not reserved for deletions. All Plugins API requests that create, change, or delete something count against the same 60. The Plugins API serves Claude Enterprise organizations only, and the limit is counted for the organization as a whole.